# Worked example: fixing a failing test in a newly cloned repository with Claude Code

Priya clones a repository whose test suite has one failure and opens Claude Code in the directory.

**Trusting the directory.** She reviews the repository and approves it in the workspace trust dialog. This approval is called workspace trust. Before she gives it, Claude Code withholds some content that the repository supplies, including project allow rules and marketplaces defined in `.claude/settings.json`.

**Setting the finish line.** Her request is: "Fix the failing date test. Run the test suite and continue until it passes." Naming a runnable check creates a verification loop. A build or a screenshot comparison could serve the same purpose.

**Delegating the search.** Claude spawns the built-in Explore subagent to locate the date handling code. A subagent is a specialized assistant that has a context window of its own, a custom system prompt and specific tool access, and it operates under Priya's permission rules. It returns a summary to the main conversation. Plan and general-purpose are also built in.

**Acting.** Claude reads a file, edits code and runs a shell command for the tests. Each of these actions is a tool, as was spawning the subagent, and each result guides the next step. Without tools Claude could only have replied with text for Priya to apply.

**Iterating.** The first edit looks plausible, but the test still fails, so Claude tries again until the suite passes.

**Scaling up.** For the larger tasks that follow, Priya runs `/effort ultracode`. This setting has Claude plan a dynamic workflow for every substantive task in the session, at the cost of more tokens per request.